**Delivering MCP servers to Claude Desktop from a bootstrap server**

A bootstrap server's configuration response can start processes on a Claude Desktop user's device, because it may deliver a `stdio` MCP (Model Context Protocol) entry that names a local command. It can equally deliver remote servers over `http` or `sse` and the built-in `websearch` and `microsoft365` connectors. If an entry goes missing, check whether its server URL or OAuth authorization-server URL is non-HTTPS or loopback; such entries are dropped, with the affected keys and reasons written to the desktop log. All of these entries go in the `managedMcpServers` key.